While updating the company's software inventory, an administrator named Kofi adds a row for the Claude add-on that developers use in their editors. One column asks where it is downloaded from, and another asks who looks after that download channel. He is about to type "Anthropic" in both.

Those are two different answers for the Claude Code extension for VS Code. Anthropic submits extensions for publication to two places, the Visual Studio Marketplace and the Open VSX Registry, so either can go in the first column. The marketplaces themselves are third-party software, and Anthropic doesn't endorse, maintain, or audit them. Kofi's second column should therefore record a third party. Anthropic's stated part is submitting the extension for publication.